Every Monday, an IT administrator named Rosa works through a list of new hires who need to be asked into the company's Anthropic organization. Her onboarding service is written in Go, and she would like it to handle this step and look up each request later.

Organization invites in the Anthropic Go SDK fit this job. `client.Organization.Invites.New` creates an invite through POST /v1/organizations/invites, using a body of type `anthropic.OrganizationInviteNewParams`. Later, `client.Organization.Invites.Get` fetches a single invite by its ID through GET /v1/organizations/invites/{invite_id}. Each method returns `*anthropic.OrganizationInvite` and an error, so the same handling code serves both.

```go
// body is an anthropic.OrganizationInviteNewParams
invite, err := client.Organization.Invites.New(ctx, body)
if err != nil {
	return err
}

// later, with the invite's ID in inviteID
invite, err = client.Organization.Invites.Get(ctx, inviteID)
```